`"drop_block"`, a value of `prefix_mismatch_behavior` that keeps Claude requests succeeding by dropping invalid thinking, is not enough after removing a secret, personal data or injected text. It leaves the blocks in the stored history. Delete every `thinking` and `redacted_thinking` block after the first place the text appeared, or all of them if the text was in `system` or `tools`. Any such block can repeat the text, and its contents cannot be read or edited.